**My database tool times out and Claude gets the raw error**

*With the SDK tool runner, a failed `search_database` result goes back into the conversation. I'd like to decide for myself what happens on a failure. Does that mean rewriting everything as a manual loop?*

No rewrite is needed. The tool runner (beta), which executes your tools and returns their results to Claude, lets you look at a result before it is sent. The helper is `generate_tool_call_response()` or `generateToolResponse()`, depending on the SDK. Call it, inspect the result from `search_database`, and if it shows a failure, either stop the loop early or handle the error in your own code. Both names are SDK helpers, so there is no API parameter to set for this.